Refusing new uploads and new batch jobs in workspace `wrkspc_01AbCdEf23GhIj` in `us-west-2` takes one short IAM statement on Claude Platform on AWS. Creation is all that it blocks, and the principal still needs an Allow policy beside it to do anything, synchronous inference included.

```json
{
  "Version": "2012-10-17",
  "Statement": [
    {
      "Effect": "Deny",
      "Action": [
        "aws-external-anthropic:CreateBatchInference",
        "aws-external-anthropic:CreateFile"
      ],
      "Resource": "arn:aws:aws-external-anthropic:us-west-2:123456789012:workspace/wrkspc_01AbCdEf23GhIj"
    }
  ]
}
```

The pattern is called feature lockdown, and it suits a workspace handling Zero Data Retention (ZDR) data that must not persist server-side.